A starting dose for humans is justified in a draft drug protocol by calculating the human equivalent dose from preclinical work. That work is summarized first: efficacy from in vitro studies, animal models and dose-response, and toxicology spanning acute and chronic toxicity, carcinogenicity, genotoxicity, reproductive toxicity and the NOAEL, or no observed adverse effect level. Claude writes this as the Nonclinical Studies part specified by the clinical-trial-protocol skill in the anthropics/healthcare repository.